A relocation-advice site has two calculators built on the Claude API. One pulls rent figures from city web pages and compares them, and the other works only on numbers the user types in. Both let Claude write and run code, and the developer notices that only the second one accumulates running time on the bill.

The code execution tool is billed in one of two ways. If the request also includes `web_search_20260209` or `web_fetch_20260209` (or a later version of either), code execution calls add no charge beyond standard input and output token costs. That covers the first calculator, which includes web fetch. With neither tool in the request, code execution is billed by execution time, and that time is tracked separately from token usage. Each web search still carries its own per-search fee, while web fetch costs only tokens.